Under the ap-processor skill in Anthropic's Small Business plugin, remit-to details (the information on where payment is sent) that differ from the vendor record on file are treated as a flag. The owner verifies the difference by phone, using the number already on file. The bill is never a reason to update the vendor record. For this rule the skill points to `untrusted-content.md`, a file shared across the plugin.